Every time the copywriting agent behind a greeting-card shop needs a tone tweak, its developer creates a brand-new agent and pastes the new ID into the backend. Claude Managed Agents (beta) makes that unnecessary, because agents are versioned. Calling `agents.update()` in the SDK, under `client.beta.agents`, changes the existing agent. An update that actually changes something produces a new version, and the agent ID stays the same.

Which sessions pick up the tweak depends on when and how they were created. A new session that doesn't pin a version gets the new one. A session created before the update carries on with the version it started with, so a customer who is halfway through drafting a wedding card still gets the old tone. To see the change, the developer starts a fresh session without a pinned version.